**Q: I use Claude in my browser and in the desktop app. Where do I click to find the monthly summary of how I've been using it?**

That summary is the monthly recap, and it lives in Settings under the name Reflect. In Claude on the web or in Claude Desktop, go to **Settings > Wellbeing**, find **Reflect**, and select "View." If your account shows the older Settings layout, go to **Settings > Reflect** instead. The recap then loads for the past month.

You need a Free, Pro, Max, or Ultra plan with memory turned on, since Team and Enterprise plans don't include the recap. The feature is rolling out gradually, so check back later if you don't see it yet.